A script that prepares an image for the Claude API can die before any request is sent if it builds the file path from a variable that ES modules lack. In an ESM TypeScript file, two such variables are undefined: `__dirname` and `__filename`. Touching either of them ends in `ReferenceError: __dirname is not defined` at runtime. A bare relative path, resolved against the current working directory, avoids the error.

```typescript
import fs from "fs";

const bytes = fs.readFileSync("./sample.png"); // no __dirname needed
```